When a network sends outbound traffic through an HTTP forward proxy, even one that intercepts TLS, a Claude Enterprise MCP tunnel can follow that route. The tunnel client and the setup component are both able to connect to Anthropic this way. Such a deployment contains two proxies that should not be confused: the network's forward proxy, and the proxy that is part of the tunnel stack, named `mcp-proxy`.